Rashid, who maintains internal tools for a restaurant group, has created his Zoom app and deployed the server, yet his bot is nowhere to be found in the company chat.

A missing subscription explains this symptom. The Team Chat setup guide in the Zoom plugin, part of Anthropic's knowledge-work-plugins repository, calls it critical: a bot will not appear in Zoom Team Chat unless Team Chat Subscription is enabled.

The subscription holds the bot's webhook settings and takes two values. The **Slash Command** is the command that invokes the bot, and the **Bot Endpoint URL** is the webhook endpoint. The guide's examples are:

```
/mybot
https://yourdomain.com/webhook
```

Rashid enables Team Chat Subscription for his app, then enters his own command and the address of his webhook.